Log lines from a podcast studio's show-notes agent include a link for inspecting each run, built from an example that had the word `default` in its path. The studio's API key, however, belongs to a separate workspace. Claude Managed Agents places a session's trace at `https://platform.claude.com/workspaces/default/agents/sessions/<session ID>`, and the `default` segment is right only when the API key is in the Default workspace. For any other key, the workspace ID takes its place. With the Ruby SDK, where `session` is the result of `client.beta.sessions.create`, the studio's developer can build the address this way:

```ruby
workspace = "your-workspace-id" # "default" if the API key is in the Default workspace
puts "Trace: https://platform.claude.com/workspaces/#{workspace}/agents/sessions/#{session.id}"
```

The final segment is the value of `session.id`, so printing the link right after the session is created gives every run its own trace address.